**Years ago we signed some zero data retention terms with Anthropic, so I assume we can go straight to AWS and switch on ZDR for our end customers on Amazon Bedrock?**

Talk to your Anthropic account team first. Terms that you accepted earlier might not cover offering zero data retention (ZDR) to end customers, so ask whether they do, and whether your company can offer ZDR at all.

In the same conversation, list the AWS accounts that you plan to use, and point out each one that serves Claude Fable. An account that serves Claude Fable has to wait: don't opt it in until the account team has answered you.